How does a script know the change took hold? A Ruby developer at a farm-management software company has just switched off a cooperative's special status and currently waits a day before assuming success.

Claude Platform offers a direct check. After removing the eligibility mark for Enterprise Frontier Safeguards (EFS), retrieve the customer's user profile and read `programs.efs`. It usually empties within seconds, which the Ruby SDK shows as `nil`. The same state appears as `null` in general, `None` in Python and Rust, and `Optional.empty()` in Java; C# and Go name the field `Programs.Efs`.

If the field still has a value after 10 minutes, some features might still be in effect, and the company should contact its Anthropic account team. One known cause of a lasting value is that Anthropic also approved the customer's own application, which removing the mark doesn't end.